# Worked example: auditing an existing Python eval runner before hillclimbing

A team has a Claude-powered app and a Python script that already runs and grades its eval cases. They plan to start a hillclimb loop with the claude-api skill, trying variants of the app round by round against a baseline. Their machine has neither `node` nor `bun`.

**Should the script be replaced?** No. An existing runner stays. The skill's `runner-scaffold.mjs` serves here as a yardstick, and the comparison happens before the loop starts.

**Is a JavaScript runtime needed for the runner?** The scaffold itself runs under `node` or `bun`, but the team installs neither. A runner in the project's language can meet the same contract: rows in `results.jsonl`, transcripts at `traces/<id>_rep<k>.json`, an `errors.jsonl` file, and variant directories named `baseline` or `v<N>`. Field details are in `shared/evals/report/SCHEMA.md`.

**What does the audit find?** The team lists the scaffold's properties and marks the script against each.

| Scaffold property | Team's script |
|---|---|
| `--variant`, `--model`, `--reps`, `--timeout-s` flags | Only `--model` |
| Rep-aware filenames with resume | Missing |
| Jittered backoff | Present |
| Per-case wall-clock ceiling | Missing |
| Failure sidecar | Present |
| Harness-integrity gate | Missing |
| Served-model assertion | Missing |
| Read-only `_state.json` | Present |
| Frozen-pairwise-reference handling | Missing |

The team fills the gaps in Python and keeps its loading and grading logic. The aim is the condition the scaffold starts in: because its properties are built for hillclimbing, introducing `v2` takes a single flag instead of a refactor.